A school-timetable generator used to ask a coordinator about every agent action. The developer handed those decisions to the server, deleted the approval screen as dead code, and now finds an occasional session stuck with nothing happening.

Under the `auto` permission policy in Claude Managed Agents, the server evaluates each tool call, and one of the three outcomes is a pause. It happens when the server reaches no determination about the call. The session then pauses exactly as it does under `always_ask`: it emits `session.status_idle` with `stop_reason.type: requires_action` and waits. With async tools only that call waits, and the idle event might not come.

The paused event shows `evaluated_permission` as `"ask"`, with `reason_code` `"indeterminate"` in its `evaluation`. The approval screen has to return, answering with the triggering event's `sevt_...` ID:

```json
{ "type": "user.tool_confirmation", "tool_use_id": "sevt_abc123", "result": "allow" }
```

A `result` of `"deny"` rejects the call instead.